**Standing up a new Ankra cluster from Claude**

Seven items make up the setup of a fresh Ankra cluster in the Ankra plugin for Claude. Provider, region and instance family are three of them, and GitOps, ingress, DNS and TLS complete the list. Users of the plugin, which is listed in the Claude marketplace for Kubernetes on Ankra, cover all seven with one slash command, `/ankra-new-cluster`.